A laundromat chain's agent checks which washers are free through a machine-status service. To keep the key out of the system prompt, the developer tucked it into the agent's definition and considered the job finished.

On Claude Managed Agents (beta), that spot is no better. Keys belong in none of three places: system prompts, agent definitions, or messages. Every secret goes into a vault, the store where Managed Agents holds credentials for an agent. After removing the key from the definition and saving it in a vault, the developer connects the two by passing the vault's ID when creating the session or the deployment. The field is `vault_ids`, spelled `vaultIds` in Java, `vaultIDs` in PHP, `VaultIds` in C#, and `VaultIDs` in Go. If the key is stored as an environment variable credential, the agent needs a cloud environment, since self-hosted sandboxes do not support that credential type.